**Worked example: from a Snowflake table to a styled Felt layer**

Suppose an analyst keeps store locations in a Snowflake table and wants them on a map. The Felt Maps plugin from the Claude marketplace fits this case, because its listing says the Felt MCP (Model Context Protocol) server lets Claude run geospatial analysis end-to-end. That includes querying connected databases and storage with spatial SQL. Snowflake is one of the named systems, alongside Databricks, BigQuery, PostgreSQL and S3.

The plugin's tool names suggest which tools relate to each stage. The order below is one plausible path and not a prescribed procedure.

1. **Finding the table.** Three data source tools concern discovery: `browse_data_sources`, `browse_data_source_tables` and `inspect_data_source_table_columns`.
2. **Using the data.** The other three data source tools are `get_tabular_data_from_data_source`, `add_data_source_table_to_map` and `create_layer_from_data_source`. The last two names point toward putting data on a map.
3. **Checking the layer.** Among the layer tools, `poll_layer_processing_status`, `get_map_layers`, `inspect_layer_columns` and `get_layer_properties` refer to examining a layer's state.
4. **Changing the layer.** The remaining layer tools are `update_layer_properties`, `duplicate_layer_to_map` and `delete_layer`. For appearance, the listing says Claude builds and styles layers with Felt Style Language (FSL).
5. **Finishing.** The analyst might want a few stores marked or a sales area outlined. The server lets Claude manage annotations such as pins and polygons, and it also supports uploading files and sharing maps, so the result can go to colleagues.